**DATA_HAND_SHAKE_REQ and the MEDIA_DATA messages in Zoom RTMS**

`DATA_HAND_SHAKE_REQ` (`msg_type` 3) is the handshake, carrying media params, that a client sends on the Zoom RTMS media WebSocket; the server replies with `DATA_HAND_SHAKE_RESP` (`msg_type` 4). The server then delivers content under five types: `MEDIA_DATA_AUDIO` (14), `MEDIA_DATA_VIDEO` (15), `MEDIA_DATA_SHARE` (16, screen share), `MEDIA_DATA_TRANSCRIPT` (17) and `MEDIA_DATA_CHAT` (18). The manual WebSocket example in the partner-built Zoom plugin (anthropics/knowledge-work-plugins) routes each type to a handler:

```javascript
case 14: handleAudioData(msg); break;       // MEDIA_DATA_AUDIO
case 15: handleVideoData(msg); break;       // MEDIA_DATA_VIDEO
case 16: handleShareData(msg); break;       // MEDIA_DATA_SHARE
case 17: handleTranscriptData(msg); break;  // MEDIA_DATA_TRANSCRIPT
case 18: handleChatData(msg); break;        // MEDIA_DATA_CHAT
```